**Q: I handle our budget, and I assumed the ask-Claude feature in Claude Academy would show up as an add-on on our invoice. How much is it?**

It isn't billed as an add-on. "Claude in Academy", the organization setting that lets members use Claude-powered features in Claude Academy, carries no separate charge. It does draw on usage, though. Each question a member asks Claude in Academy is counted against that member's normal Claude usage, in the same way a chat message is. For an organization that has turned on usage credits, the monthly spend limits already in place cover these questions too. So the thing to plan for is ordinary member usage, not a new fee.